Noor's company limits which machines Claude Desktop may reach over SSH. She has just given developers a way to create machines on demand for Claude Code, and every new machine gets a name that the approved list has never seen.

The list is the `sshHostAllowlist` managed setting, and the on-demand machines come from an `sshHostCommands` entry. When the allowlist is set, it needs a pattern matching the hostname of every machine that the entry's command creates. To find that hostname, Noor runs `ssh -G <host>` on a user's computer with a host that the command prints:

```sh
ssh -G devbox-1234.example.com
```

She reads the `hostname` line and adds a pattern that matches it. For computers running a version before Claude Desktop v18.35363.0, she also adds a pattern matching the host that the command prints, without the `user@` part.